Sending a beta once, on the request that asks Claude for a summary, does not cover the rest of the conversation on Amazon Bedrock (`bedrock-runtime`). The summary arrives as a single `compaction` content block, and each subsequent InvokeModel request that carries this block needs the beta as well. If the second, third and fourth requests all include the block, all three send `compact-2026-09-04`. This applies to compaction on demand, a beta feature limited to supported models.